**Comparing the Pylon tools for Claude by record type**

The Pylon integration, listed in the Claude Marketplace on claude.com, gives Claude ten tools for Pylon's customer support platform. A tool here is a named operation that the integration provides. Sorting the ten by the record they concern shows how the coverage differs.

| Record | Create | Get | Search | Update | Total |
|---|---|---|---|---|---|
| Issues | `create_issue` | `get_issue`, `get_issue_messages` | `search_issues` | `update_issue` | 5 |
| Accounts | none listed | `get_account` | `search_accounts` | `update_account` | 3 |
| Contacts | none listed | `get_contact` | none listed | none listed | 1 |
| Users | none listed | `get_user` | none listed | none listed | 1 |

Support issues account for half of the set. They are the only record type with a tool under all four verbs, and the only type with two `get` tools, since `get_issue_messages` sits alongside `get_issue`. That weighting matches the integration's stated purpose of searching, managing, and resolving customer issues directly from Claude.

Accounts come second with three tools. They share the get, search and update pattern of issues, but the ten tools include no creation tool for accounts.

Contacts and users have the narrowest coverage. Each has a single retrieval tool, `get_contact` for contacts and `get_user` for users, with no search or update counterpart among the ten.